The maintainer of a spreadsheet-formula explainer keeps tuning a number that fixes how many tokens Claude Sonnet 4.6 may spend reasoning. Simple sums waste the allowance, while nested lookups seem to need more.

That number is `budget_tokens`, the setting of extended thinking, the manual mode from earlier models. On Claude Sonnet 4.6 extended thinking is deprecated. The mode to use is adaptive thinking, in which Claude Sonnet 4.6 decides for itself how much to think about each request. The developer still has a control: the effort parameter steers adaptive thinking, and on the Claude API it defaults to `high` for Claude Sonnet 4.6.

The fix for the formula explainer is to stop hand-tuning `budget_tokens`, adopt adaptive thinking, and adjust effort when the overall amount of thinking should change.